A volunteer who maintains a community theater's rehearsal-scheduling assistant on a single machine wants to try out a saved database copy while the cast keeps using the tool.

On Docker Compose, self-hosted Claude Managed Agents allows that. The stack stays running, and one command from its Compose directory creates a second database and loads the backup:

```bash
docker compose exec -T postgres sh -c 'psql -U "$POSTGRES_USER" -d postgres \
    -c "DROP DATABASE IF EXISTS ${POSTGRES_DB}_restored" -c "CREATE DATABASE ${POSTGRES_DB}_restored"' \
  && age -d -i cma-backup.agekey cma_server-<old-version>.dump.age \
  | docker compose exec -T postgres sh -c 'pg_restore -U "$POSTGRES_USER" -d "${POSTGRES_DB}_restored" --no-owner --exit-on-error'
```

He replaces `cma_server-<old-version>.dump.age` and `cma-backup.agekey` with the paths of his backup and its backup key. He does not touch `$POSTGRES_USER` or `$POSTGRES_DB`, because the container sets them. The backup passes if it loads with no error. He starts no server on the `_restored` database and deletes it when the test ends.